**Headers of Retrieve a Message Batch**

`anthropic-version`, `anthropic-beta` and `anthropic-workspace-id` are the three headers listed for the Claude API endpoint `GET /v1/messages/batches/{message_batch_id}` (Retrieve a Message Batch, beta reference). All three are marked optional. `anthropic-version` takes a string, for example `2026-10-21`. `anthropic-beta` takes an array of `AnthropicBeta` values. `anthropic-workspace-id` takes a string, and it appears in the example request for Claude Platform on AWS.